**Why a Windows session may use PowerShell rather than Git Bash**

A Windows session that runs in PowerShell rather than Git Bash may be on a computer where Git is reachable only from a relative PATH entry, a network (UNC) PATH entry, or a link that leads to a network share. As of Claude Desktop v4.23118.1, released 2026-11-09, Claude Code no longer found the programs it launches itself, git included, in those three ways.